Suppose a group inside an agency, such as one bureau, needs its own owners, its own member list, its own seat assignments, and its own configuration in Claude for Government. The unit that holds all of these is the organization. People in the same organization draw on one pool of seats and follow one set of policies, and the organization carries spend caps of its own.